Mei's company reaches Claude through its AWS account. She found a command for looking up an agent credential store, but it points at `api.anthropic.com` and expects an Anthropic API key, while she has AWS access keys.

On Claude Platform on AWS, the beta Retrieve a Vault call uses a regional host and AWS request signing. A vault holds credentials for Claude Managed Agents to use during sessions. The URL contains her region, and curl signs the request through `--aws-sigv4` and `--user`:

```bash
curl https://aws-external-anthropic.$AWS_REGION.api.aws/v1/vaults/$VAULT_ID \
    -H 'anthropic-version: 2026-10-21' \
    -H 'anthropic-beta: managed-agents-2026-04-01' \
    --aws-sigv4 "aws:amz:$AWS_REGION:aws-external-anthropic" \
    --user "$AWS_ACCESS_KEY_ID:$AWS_SECRET_ACCESS_KEY" \
    -H "x-amz-security-token: $AWS_SESSION_TOKEN" \
    -H "anthropic-workspace-id: $ANTHROPIC_AWS_WORKSPACE_ID"
```

Mei's region goes in two places, the hostname and the signing string, and her access key ID and secret are joined by a colon.